Athena Intelligence, whose autonomous agent runs on Claude, configures its workflows with natural language system prompts, meaning instructions to the model written in ordinary language, in place of custom model training. Anthropic's case study says business users can therefore set up and adjust workflows without developers. It also reports that, after the initial deployment, Athena onboards new departments in hours.